An esports league's Go backend should answer questions about brackets by letting Claude fetch match results. The developer needs to know how to start the exchange and how to recognize the end. The Go SDK's tool runner for the Claude API, a beta helper that runs tools and manages conversation state, covers both.

```go
runner := client.Beta.Messages.NewToolRunner(
	[]anthropic.BetaTool{getMatchResult},
	anthropic.BetaToolRunnerParams{
		BetaMessageNewParams: anthropic.BetaMessageNewParams{
			Model:     anthropic.ModelClaudeOpus5_6,
			MaxTokens: 1024,
			Messages: []anthropic.BetaMessageParam{
				anthropic.NewBetaUserMessage(anthropic.NewBetaTextBlock(
					"Who advanced to the semifinal?",
				)),
			},
		},
		MaxIterations: 10,
	},
)

for {
	message, err := runner.NextMessage(ctx)
	if err != nil {
		log.Fatal(err)
	}
	if message == nil {
		break
	}
}
```

`NewToolRunner` receives the tool slice first, here holding the league's `getMatchResult` tool, followed by the request settings and `MaxIterations`. Each `NextMessage(ctx)` call advances the loop. Check `err` before anything else; a nil `message` means that the conversation is complete.